**Q: Which model is underneath Claude Duet?**

Claude Duet is powered by Opus 5.5. Claude Duet is Anthropic's proactive agent, offered as a research preview, that you hand tasks to by message and that keeps working while you are away. When it prepares a morning brief, drafts a reply for your approval or builds a dashboard, Opus 5.5 is the model behind the product. The preview is on a waitlist for Claude Pro and Max subscribers in the US.